Six new engineers start on Monday, and Dana, who handles identity for her agency, has begun a spreadsheet of separate logins for the terminal coding tool. She can delete it.

The Claude Code command-line tool, in early access in Claude for Government, signs users in to the same accounts as the Claude for Government portal. The accounts must exist before the engineers connect, and each person needs two things. The first is a routing rule that covers that user. The second is a seat tier with at least one model enabled.

Dana's real checklist is to confirm both items for all six people. She should also check that a tenant administrator or organization owner has turned on the **Claude Code** switch on the **Config** page, since it is off by default.